**Start dates: the event that makes zero data retention apply**

Asking for zero data retention and having it are separate moments. Claude Opus 5.6 requires 30-day retention unless an organization qualifies to use it without, so a project schedule should name the event that each path waits on.

**Applying without an account team.** For an organization with legacy zero data retention (Legacy ZDR) that needs to apply in the Verification Portal, the event is Anthropic's approval. Before then the existing arrangement doesn't cover Claude Opus 5.6, and approval isn't certain.

**Using a cloud provider.** The event is Anthropic's confirmation of eligibility, which the organization requests from its account team. AWS can also confirm eligibility on Amazon Bedrock. Until Anthropic has confirmed, the model runs with 30-day retention.

**Internal use and non-promptable offerings.** For cloud provider users and for organizations with an Anthropic account team, that team's confirmation is the last step, and no additional terms with Anthropic are signed.

**Promptable offerings.** Those same organizations face one more event: accepting the Platform Zero Data Retention terms, which must come first unless signed terms already cover the model.

**Running a platform for your own customers.** Schedule both the account team's confirmation and acceptance of the Platform Zero Data Retention terms. Acceptance drops off the schedule if earlier terms cover Claude Opus 5.6, or for non-promptable offerings when the account team confirms that the platform has no other kind.

**Enterprise Frontier Safeguards ZDR (EFS ZDR, in beta).** This arrangement is separate from the Legacy ZDR cases above and applies once the organization's setup takes effect. Its ratings in the feature eligibility tables cover only `api.anthropic.com`. Where they speak of data "not stored", they mean not stored by Anthropic, because Sealed Safety Data goes to the organization's own storage.